**Two processes in my app might edit the same Managed Agents memory. How do I make sure my update only lands if the content is still what I last read?**

Use a `BetaManagedAgentsContentSHA256Precondition` on the update. In the beta Memories API for Claude Managed Agents, it applies the update only if the memory's current content has the hash you give in `content_sha256`. When the hashes differ, the request fails with HTTP status 409; retrieve the memory and retry.

One exception applies. If the memory already has exactly the `content` and `path` that you requested, the request succeeds even though the hashes differ. A mismatch therefore fails only when your update would change something.